Priya runs IT for a logistics firm. Dispatchers keep changing how chatty Claude is in their Slack channel, and she wants to freeze the settings while still letting the shift lead adjust them.

Her firm uses Claude Tag, which is Claude working in Slack channels on Team and Enterprise plans. A channel's Configure page normally shows its connections and allowed domains read-only, lists its routines, and lets members add plugins. Channel members in the Claude organization can also change **How Claude participates**, the choice that governs when Claude Tag replies.

Priya sets **Channel member edits** to **Block**. The whole page then turns read-only for members, **How Claude participates** included. A channel manager she has assigned, here the shift lead, can still edit the channel instructions and the default model, and can still change **How Claude participates**.